**Why a gateway alias receives the `thinking` field**

When an LLM gateway exposes a model under its own alias, Claude Code does not recognize the name and assumes it refers to a current model. The request then carries the same field that Claude Code sends to Claude Opus 4.6, Claude Sonnet 4.6, Claude Haiku 5.5, Claude Fable 5 and models after them:

```
thinking: {"type": "adaptive"}
```

No `anthropic-beta` value accompanies it. This field is how Claude Code asks for the feature called adaptive reasoning.